KoalaFix, the shared team memory connector, states in its Claude marketplace listing what data it keeps. It keeps what users and their agents save. It keeps the topic of a team search that found nothing, with secrets removed, for 14 days. It also keeps a record of which facts each person was shown, and that record is held for 90 days.